**Q:** I want two-channel audio from Zoom RTMS in uncompressed PCM. I can pair stereo with any codec, can't I?

**A:** You can't. The Zoom plugin's RTMS data types reference (the `rtms` skill in anthropics/knowledge-work-plugins) marks stereo with the note "Only with OPUS codec!". The channel setting is the `AUDIO_CHANNEL` enum, which has two values: 1, `MONO`, which is the default, and 2, `STEREO`. Uncompressed PCM is `L16`, value 1 in the codec enum `MEDIA_PAYLOAD_TYPE`, so it cannot be paired with `STEREO`. To get stereo, choose `OPUS`, a compressed codec with value 4 in that enum. If you stay with `L16`, use `MONO`.